**An unexpected file in the changes**

Suppose Claude Code worked unattended and edited a file that had nothing to do with what you expected. You could read its closing report, find nothing odd, and ship the work without learning of the edit. Opening `git diff` would expose it, because the diff lists the changes that were actually made. Relying on the report alone is the trap of the tidy summary, in which well-written prose gets mistaken for evidence that the code is sound.